**The CI account counted as a reviewer**

Sofia, a DevOps engineer, restricted approvals to humans, yet a pull request passed after only the team's automation account, `acme-ci`, approved it. A script drives that account.

Claude Approvals calls such an account a machine user: a user account that a script or an agent drives. In a policy rule's `seats`, the `from` list says who can fill a seat, and a machine user can fill a seat that lists `humans`. To keep one out, Sofia adds its login as an exclusion:

```yaml
seats: [{ count: 1, from: [humans, "!pr/authors", "!acme-ci"] }]
```

The other exclusion, `"!pr/authors"`, leaves out the pull request's known authors. It has a limit: on a fork's pull request, Approvals can miss who pushed.